**Decision guide: does Meta Ads by OG cover the job?**

The Claude marketplace lists a plugin called Meta Ads by OG: Facebook & Instagram Ads, which lets a person run Facebook Ads and Instagram ads from Claude once their Meta ad account is connected. The questions below compare common needs with what the plugin's listing claims.

*Is the advertising on Facebook or Instagram?* Those are the two platforms in the plugin's name. Its included component, `meta-ads`, is described as "Meta Ads (Facebook and Instagram) with Opus Growth".

*Which kinds of ad are needed?* The description of `meta-ads` names Instagram post ads, click-to-WhatsApp ads, Messenger ads and Instagram Direct ads. It also lists campaigns, ad sets and ads in general.

*Does the work involve leads or targeting?* Lead forms and audiences both appear among the things that `meta-ads` covers.

*Is the need mainly reporting?* The listing promises live performance reports and names three ways of dividing them: age, country and placement.

*Is the goal to find out what is going wrong?* According to the listing, the plugin shows where ads cost more or were rejected.

*Do pixels and conversions matter?* The listing says that the plugin checks the user's Meta Pixel, and the description of `meta-ads` includes pixels and conversions.

A need that matches one of these answers falls within what the Meta Ads by OG listing states. In every case the starting requirement is the same, which is a Meta ad account to connect to Claude through the plugin.